**Unrecognized tool name in my Claude dispatcher: raise or return?**

Raise, provided your Python loop wraps each call in `try` / `except`. The `except` branch is what adds `"is_error": True` to the `tool_result`, the flag that marks the call as failed for Claude. A returned error dict throws nothing, so it would travel the success path with no flag. Have the dispatcher signal every failure by raising:

```python
def run_tool(name, tool_input):
    if name == "create_calendar_event":
        if "attendees" in tool_input and len(tool_input["attendees"]) > 10:
            raise ValueError("Too many attendees (max 10)")
        return {"event_id": "evt_123", "status": "created", "title": tool_input["title"]}
    raise ValueError(f"Unknown tool: {name}")


try:
    result = run_tool(block.name, block.input)
except Exception as exc:
    tool_results.append(
        {
            "type": "tool_result",
            "tool_use_id": block.id,
            "content": str(exc),
            "is_error": True,
        }
    )
```

Here `block` is the `tool_use` block from Claude's response.